Before adding anything to her setup, Hana, a freelance backend developer, likes to know exactly what comes in the package and which outside address it will talk to. A client has asked her to use AppTweak's plugin for API work, so she looks up its contents first.

The AppTweak API plugin in the Claude marketplace includes two components. The first is the AppTweak API MCP, which connects to `app.apptweak.com`; that is the address Hana was looking for. The second is named `apptweak-api-guidance`, and it explains AppTweak's two AI plugins and when each applies. Both are listed under "What's included" on the plugin's marketplace page. The plugin as a whole, made by AppTweak, is for exploring the AppTweak API documentation and executing API requests from a coding agent.